**Too many near-duplicate tools on one agent**

Defining a separate tool for every small operation leaves Claude with many similar options to pick from, which makes selection more ambiguous and the tool set harder to navigate. For custom tools in Claude Managed Agents (beta), the recommended design is consolidation. Creating, reviewing and merging a pull request, for instance, need not be the three tools `create_pr`, `review_pr` and `merge_pr`. A single tool can handle them all, with the specific operation chosen through an `action` parameter.